Last week a fitness-coaching app gave its training-plan agent somewhere to keep notes between sessions. Since then, those sessions fail as soon as the company's own worker picks them up.

The notes live in a memory store attached to a Claude Managed Agents session, and the self-hosted drain loop is calling the item handler without the work item's `secret`. When the secret is omitted, sessions that have memory stores fail at claim time. The secret is what lets the worker mount the session's stores.

In Python, the fix is one argument:

```python
await client.beta.environments.work.worker(workdir="/workspace").handle_item(
    work_id=work.id,
    environment_id=environment_id,
    session_id=work.data.id,
    environment_key=environment_key,
    work_secret=work.secret,
)
```

TypeScript writes `workSecret: work.secret` in `handleItem`, and Go writes `WorkSecret: item.Secret` in `environments.HandleItemOptions`. A drain loop should pass the secret for every item it claims from the work queue, whether or not a given session has a store attached.